The metrics-review skill in Anthropic's product-management plugin recommends visual status indicators on product dashboards, using color so that health can be read at a glance. It assigns two meanings to each of three colors. Green marks a metric that is on track or improving. Yellow marks one that needs attention or is flat. Red marks one that is off track or declining.